**Terraform starting points for a Claude agent and for a scheduled agent**

For an agent that runs on a cron schedule, the Anthropic Terraform provider's repository supplies a complete Claude Managed Agents configuration named `scheduled-deployment`. For an agent together with an environment, it supplies `quickstart`, located at `examples/managed-agents/quickstart/`. Either configuration can be copied from anthropics/terraform-provider-anthropic and run once the user has a profile or API key for the workspace being targeted.